**Q: My plan is one all-purpose custom subagent for Claude Code with every tool enabled, which I'll email to my teammates. Sound reasonable?**

That plan goes against three recommended practices for Claude Code custom subagents, the specialized assistants that run in their own context window.

First, design focused subagents. Each one should excel at one specific task, so a reviewer, a debugger, and a data analyst belong in separate definitions.

Second, limit tool access. Grant only the permissions that the subagent needs, which serves both security and focus. A debugger that fixes bugs needs Edit, for example, while a reviewer can leave it out.

Third, share project subagents by checking them into version control, which is how your team gets them.